Two fallbacks cover a Claude for Manufacturing run that cannot get the plant profile from its setup page. If the session has no artifact tools, or one of their calls is refused, the skill works from the files as printed and does not mention a page at all. If neither a setup page nor a file at `profile_path` exists, it looks for a profile saved the older way. In Cowork that means the project's memory and in Claude Code it means `CLAUDE.local.md`, and in both places the skill reads the `## Plant context` block.